**Returning to the configuration window from the sidebar**

Suppose you applied a third-party inference configuration to Claude Desktop, started the app on it, and now want to see the in-app configuration window again. One route goes through the sidebar. Provided that neither a bootstrap server nor a managed profile is delivering the configuration, your account menu at the bottom of the sidebar contains an item that brings the window back. That item is labeled **Setup**.